A person looking for Anthropic's Claude app on a phone will see the same title in either store. The iOS version, called Claude for iOS, is found on the App Store, while the Android version, called Claude for Android, is found on Google Play. In both places the listing to look for reads "Claude by Anthropic."